The `resource` field of an RBAC Role Permission in the Claude API states what the permission applies to. It is a tagged union, meaning that its own `type` value names the kind of resource and determines which identifier fields are present. The five kinds are `organization`, `connector_tool`, `connector_scope`, `connector` and `all_connectors`. The field appears on every permission object returned by the beta List RBAC Role Permissions endpoint, part of the RBAC Roles API that is available to Claude Enterprise organizations only.